# When Claude picks a read-only PowerShell variable name in Claude Code

If Claude writes a PowerShell command around a variable that PowerShell treats as read-only, changing uppercase letters to lowercase or the reverse won't help, because the name is read-only in every capitalization. The variable needs a new name, so tell Claude to choose one. Claude Code describes such a variable with the words `read-only in PowerShell in any letter case`.